**How Claude Code recovers from a rejected tool schema**

When the API turns down a request because of one Model Context Protocol (MCP) tool's input schema, Claude Code strips part or all of the schema and resends, which keeps the tool callable. Releases older than v2.1.300 behaved differently: each turn carrying that schema failed, and the 400 error referred to the tool by position. To learn which tool was affected, search the debug log for the line that names it, which contains `the API refused this tool's input schema`.